A reviewer on a ski-resort lift-pass project left a terse comment on a pull request: one tool setting from the team's starter template is missing. The author, working in Java, hunts through the agent's configuration and its toolset and cannot see where it goes. The setting in question is async tools in Claude Managed Agents, and it is enabled when the session is created. On the `SessionCreateParams` builder, `.asyncTools(...)` takes a `BetaManagedAgentsSessionAsyncToolsEnabledParams` built with no fields set:

```java
import com.anthropic.models.beta.sessions.BetaManagedAgentsSessionAsyncToolsEnabledParams;
import com.anthropic.models.beta.sessions.SessionCreateParams;

var session = client.beta().sessions().create(SessionCreateParams.builder()
    .agent(agent.id())
    .environmentId(environment.id())
    .asyncTools(BetaManagedAgentsSessionAsyncToolsEnabledParams.builder().build())
    .title("Lift-pass review")
    .build());
```

A session is a run that refers to an already created agent and environment, shown here as `agent` and `environment`. The call goes through the Java SDK's `client.beta()` namespace.